**Q: `find` vs `read_page` for Claude's browser tool. When is each the right call?**

Both are members of the browser use tool (`browser_toolset_20260801`), and they answer different questions. `find` suits the case where Claude can describe what it wants: it sends a natural-language `query`, and your application returns up to 20 matching elements.

```json
{ "query": "search field" }
```

`read_page` is for understanding how the page is laid out. Its result is the accessibility tree rendered as text.

The output format is shared: each element is tagged with a reference such as `[ref_2]`. Members that aim at referenced elements, including `left_click`, `form_input`, and `scroll_to`, can then target what either read returned. Your own browser automation produces both results, as nothing runs on Anthropic's side.